**Comparison: Cowork plugin or Managed Agent in Claude for Financial Services**

Anthropic's anthropics/financial-services repository can be used along two routes. Both draw on the same system prompt and the same skills, so the difference lies in where the work runs and how it is set up.

| | Claude Cowork plugin | Claude Managed Agent |
|---|---|---|
| Where it runs | Installed in Cowork | Deployed through the Claude Managed Agents API, behind the firm's own workflow engine |
| Starting point | **Settings → Plugins → Add plugin** | A template under `managed-agent-cookbooks/` |
| Setup | Paste `https://github.com/anthropics/financial-services` and pick agents and verticals from the marketplace list, or upload a zip of any directory under `plugins/`, such as `plugins/agent-plugins/pitch-agent/` | Export `ANTHROPIC_API_KEY` and run the deploy script |

For the GL Reconciler agent, the Managed Agent route uses these commands:

```bash
export ANTHROPIC_API_KEY=sk-ant-...
scripts/deploy-managed-agent.sh gl-reconciler
```

The script resolves file references, uploads skills, creates leaf-worker subagents and POSTs the orchestrator to `/v1/agents`.

Some material exists specifically for the Managed Agent route. `managed-agent-cookbooks/` has one directory per agent and provides `agent.yaml`, leaf-worker subagents, steering-event examples and per-agent security notes. Each template there references the system prompt and skills of its plugin counterpart. `scripts/orchestrate.py` is a reference event loop that routes `handoff_request` events between agents via the user's own orchestration layer.

One caution applies to this route. Subagent delegation (`callable_agents`) is a Research Preview capability, and the README directs readers to the per-agent READMEs for security and handoff guidance.